**Q: What does the skill do with the hardest part of an ELA standard when planning for struggling students?**

It keeps that part and adds supports. The English language arts (ELA) reference of Anthropic's `k12-lesson-differentiation` skill holds that a standard's most demanding element "is exactly what below-level students most need to encounter with supports — not the element to remove." Its examples of such an element are identifying an author's argument and writing a claim with evidence. If a lesson's standard asks students to write a claim with evidence, the below-level version still includes that work. This position is part of Rule R2, on preserving the scope of the standard.